To teach Claude how to call the Jira and Confluence APIs in Claude Tag, an admin opens the **Skills and plugins** tab and adds plugins covering those two products. The pairing matters because of the kind of connection involved: requests go to Atlassian's HTTP APIs, with no MCP server behind them and no member's own claude.ai connector in use. The connection that makes these HTTP calls is the one listed as **Jira & Confluence**.